Calling `client.beta.organization.rbac_groups.members.add` from the Python SDK places a Claude Enterprise member in an RBAC group. In an incident workflow, the target can be an incident-responders group whose custom role grants broader access. The group's ID comes first, and the member is given as `user_id`. The result reports both `user_id` and `rbac_group_id`.

```python
client = anthropic.Anthropic()

member = client.beta.organization.rbac_groups.members.add(
    "rbac_group_01UvWxYzAbCdEfGhIjKlMn", user_id="user_01AbCdEfGh"
)

print(f"user_id: {member.user_id}")
print(f"rbac_group_id: {member.rbac_group_id}")
```